**How to migrate an MCP implementation to elicitation modes (SEP-1036)**

In the Model Context Protocol (MCP), a server sends an `elicitation/create` request to gather information from the user. SEP-1036 (created 2025-07-22) split elicitation into form mode, where data is collected in band through the client, and URL mode, where the user visits a URL outside the client. It introduced two breaking changes. The proposal is Final and does not reflect later protocol changes, so check the current specification and its changelog as well.

**Step 1: declare modes in the client.** Before the proposal, a client declared only `"elicitation": {}`. It must now name the modes it supports:

```json
{
  "capabilities": {
    "elicitation": {
      "form": {},
      "url": {}
    }
  }
}
```

A client MAY begin with form mode alone to maintain compatibility.

**Step 2: add `mode` to every request.** Each `elicitation/create` request must carry a `mode` parameter whose value is `"form"` or `"url"`. Existing form elicitation implementations continue to work once the parameter is added, which for them means `"mode": "form"`.

**Step 3: check capabilities on the server.** A server SHOULD look at the client's declared capabilities before it sends a mode-specific request. A client that lists only `form` has not declared support for URL mode.

**Step 4: compare with working code.** The proposal lists a TypeScript reference implementation of both client and server. It is the `feat/url-elicitation` branch of ArcadeAI's `mcp-typescript-sdk`, presented as a comparison against `main` in the modelcontextprotocol/typescript-sdk repository.